Requests made without TLS are refused, object versions under `slab/` can't be permanently deleted by request, and Amazon S3 is allowed to deliver inventory reports. A fourth rule turns away IAM roles with names starting `anthropic-efs-` unless they belong to this setup, so that string must stay out of the names and paths of your own roles, the deploying role among them. All four rules make up the bucket policy that the setup file creates for customer-owned storage on Amazon S3 in the Enterprise Frontier Safeguards beta.